A paralegal is preparing an evidence table for export to a spreadsheet. Several entries begin with odd characters: one quoted email line opens with a dash, a phone number starts with a plus sign, and a social media handle starts with an at sign. He wants to know how the charting tool treats such values.

The `/claim-chart` skill, from the litigation-legal plugin in Anthropic's repository anthropics/claude-for-legal, has a rule for this in its mapping step. It tells Claude to apply apostrophe-prefix neutralization, which places an apostrophe in front of the value, before writing any cell value that starts with one of these:

- `=`
- `+`
- `-`
- `@`
- a tab
- a carriage return (CR)

All three of his entries fall under the rule. The skill writes its charts as markdown, as CSV, and as Excel or Sheets.